**Worse on the cases that were read, better on the rest**

A change that loses ground on the eval cases studied during iteration yet gains on the test set can look like a lucky win for a Claude-powered app. With only a few reps (repeated runs) behind the scores, `/claude-api hillclimb` does not accept it as one and regards the result as noise. Running the eval again settles the matter: a repeat of train down and test up lets the change stay, and without a repeat it is not kept. The deciding step is the second run.